`ANTHROPIC_PROFILE` is the first of three places from which the Claude SDK resolves the active profile name. A profile is a named configuration file that the SDK and the `ant` CLI both read. After the environment variable comes the content of `<config_dir>/active_config`, a one-line file in the SDK's configuration directory. The last step is the literal name `default`. If `ANTHROPIC_PROFILE` names a profile that is missing, the SDK reports an error and does not try the next credential source.